"Carries content" is the term for a `system` message in the Claude Messages API `messages` array that holds `text`, `tool_addition` or `tool_removal` blocks (the last two belong to mid-conversation tool changes, which are in beta). Such a message faces strict placement rules, and a violation returns a 400 error. One limit concerns the opening position: a content-carrying `system` message cannot be the first entry in `messages`. Instructions meant to apply from the very start go in the top-level `system` field. Mid-conversation system messages are available on select models.